**Decoding a role ARN from the Connect storage dialog**

An engineer receives a list of role ARNs from an Organization Admin and needs to know what they mean. They belong to customer-owned storage for Enterprise Frontier Safeguards (EFS, in beta), which keeps a workspace's Sealed Safety Data in an Amazon S3 bucket in the customer's own AWS account. The role name inside each ARN follows one pattern:

```
anthropic-efs-<RoleDigest>-<ending>
```

`RoleDigest` is 20 characters long and specific to this setup. The ending is `ingest`, `read`, `maintenance`, `media-erasure`, `verify`, `transcripts` or `review`. That makes seven roles, each allowing Anthropic one kind of work.

**Where the list came from.** The admin opened the Claude Console's Data retention page, selected **Organization**, and clicked **Connect storage** under **Storage destinations**. (**Finish setup** resumes a started dialog.) A storage destination is the Console's record of the bucket. The admin must be signed in to the Anthropic organization whose workspaces will use the bucket, since the roles accept that organization's ID and no other.

**What to do with it.** The ARNs appear under **Your own tooling** in the **Create in AWS** step. On that path, the engineer creates one role per ARN, named exactly as the ARN spells it. With CloudFormation or Terraform, the deploy or apply that builds the bucket and key also builds the roles, and there is nothing further to run.

**Who may assume them.** Only roles in Anthropic's AWS account `804820989669` are trusted, and the caller must be in Anthropic's AWS organization. The caller's name begins with `anthropic-storage-broker-`, except for the `review` role, which expects `anthropic-review-broker-`. Every role also demands the customer's external ID and a source identity from its permitted set. The setup file holds each role's full policy.